A modified AI agent configuration can do as much damage as a vulnerability in code, and exploiting it is often easier. For that reason configurations deserve the rigor given to application code, using tools that most organizations already run: version control, code review and CI/CD pipelines. Because those pieces are usually in place, Anthropic's guide "Zero Trust for AI agents" counts configuration integrity among the more straightforward controls to put into practice.